**Briefing: How the Zoom Plugin Routes Problems to Surfaces**

**Subject.** This briefing covers choose-zoom-approach, a skill in the partner-built Zoom plugin for Claude, found in Anthropic's knowledge-work-plugins GitHub repository. The frontmatter of its `SKILL.md` file carries the setting `user-invocable: false`.

**Purpose.** The skill exists to match a use case to the right Zoom architecture. According to its description, it applies when the choice lies among the REST API, Webhooks, WebSockets, the Meeting SDK, the Video SDK, the Zoom Apps SDK, Zoom MCP, Phone, Contact Center or a hybrid approach. It refers to such options as Zoom surfaces and names a primary surface for each type of problem.

**Backend work.** Account management, reporting, scheduled jobs and deterministic backend automation all lead to the REST API. Getting events delivered to a developer's backend leads to Webhooks or WebSockets.

**Meetings, video and in-client builds.** A developer who wants to embed Zoom meetings in an app is pointed to the Meeting SDK. The Video SDK is the match for a fully custom video experience. Building inside the Zoom client calls for the Zoom Apps SDK.

**Phone and contact center work.** The Phone surface handles phone workflows. For Contact Center or Virtual Agent flows, the skill lists the Contact Center surface or the Virtual Agent surface.

**Labels.** The skill's table identifies these surfaces by short names: `rest-api`, `webhooks`, `websockets`, `meeting-sdk`, `video-sdk`, `zoom-apps-sdk`, `phone`, `contact-center` and `virtual-agent`.